**Where do I see which domain was actually verified for our Claude organization, and when?**

Look in the Claude Enterprise audit logs for `org_domain_verified`. That event records that domain capture was verified for the organization, and its `event_info` contains `domain`, the domain that was verified. The `created_at` column gives the time the log was written. There is no entity type for this event, which was added on 2024-09-04. Keep in mind that audit logs are for Enterprise organizations only and that an export from the "Export logs" button covers the past 180 days, so an older verification won't be in a new export.